Two engineers on a spreadsheet-automation product disagree about where to begin cutting their Claude API costs. One wants to dial the current model down. The other has noticed that a newer version of their model is out.

Claude Platform guidance gives an order for trading cost against intelligence. If the model in use has a newer version, test the upgrade first. A newer model can raise or lower the cost per task, so it needs a test on the team's own tasks before any switch. In Anthropic's coding tests, most upgrades cost less per solved task.

When no newer version exists, the starting point is an effort sweep on the current model: running the same tasks at several effort levels, such as `low`, `medium` and `high`, and comparing results. The second engineer's test comes first here, scored on cost per completed task rather than per token.